**Three values to save right after creating an environment**

You get a single chance to see the environment key for workers on a self-hosted Claude Managed Agents server. Copy three things into a secret manager at that moment: the key (`sk-ant-oat01-...`), its ID (`etok_...`), and its expiry. The expiry matters because the key lasts 365 days and needs replacing ahead of that date. All three come from the output of `cma-server-admin bootstrap`, which also prints a worker start command and export lines for `ANTHROPIC_BASE_URL`, `ANTHROPIC_ENVIRONMENT_ID` (`env_...`), and `ANTHROPIC_ENVIRONMENT_KEY`.